**Editing the visible text is only half of a redaction**

After stripping a secret from a stored Claude conversation, the messages look clean, but the job is unfinished. The same goes for personal data and injected text. One more kind of content must be deleted from the history, starting at the earliest appearance of the removed material and running to the end: every thinking block. Accept that Claude loses that reasoning from then on. This rule is part of preserved thinking, available on models including Claude Opus 5.5 and Claude Haiku 5.5.